In planning meetings at a catering firm, Sofia's developers keep saying "that bit about dates" because their specs are loose paragraphs. She wants a layout people can point to.

The example spec.md in Claude Academy's AI-native SDLC playbook offers one. It is the requirements and design spec Claude produces from intent.md, the approved request. Its header names the intent.md it came from, its status and the skills (written policies) applied:

```markdown
# Spec: claims status self-service
From: intent.md (J. Ortiz, claims operations). Status: ready for product owner review.
Skills applied: secure-api-review, brand-voice, portal-ux.
```

Five headings follow: Requirements, Design, How each constraint in the intent is met, Open questions from the intent, and Areas of concern, where each item names an owner. Requirements are numbered R1, R2 and so on, so the plan and the review can cite them.